**I'm filling in the metadata JSON that my MCP server's 401 points Claude to. What goes in `resource` and `authorization_servers`? Can `resource` just be my domain?**

It needs to be the MCP endpoint URL, and it must match the MCP URL that the user adds in Claude. If people add an address ending in `/mcp`, then `resource` ends in `/mcp` too. In this RFC 9728 document, called protected resource metadata, `authorization_servers` lists your real token issuer.

The TypeScript example server for lazy authentication builds it this way:

```ts
function protectedResourceMetadata() {
  return {
    resource: `${BASE_URL}/mcp`,
    authorization_servers: [BASE_URL],
    bearer_methods_supported: ["header"],
  };
}
```

The example lists `BASE_URL` as the issuer only because it acts as its own authorization server.